A municipal records portal needs one overview of an enormous infrastructure contract, too long for Claude's context window (the amount of text the model can take in at once). The developer's workaround is to send only the opening pages through the Claude API, which drops every clause that comes later.

Meta-summarization, a chunking method, covers the whole text instead. It has three stages:

1. Break the document into smaller, manageable chunks.
2. Have Claude summarize each chunk separately.
3. Combine the chunk summaries into a meta-summary of the entire document.

Each request in the second stage carries just one chunk, so the full contract never has to fit into a single prompt. Anthropic's legal summarization example, which defaults to `claude-opus-5-6`, cuts the text into chunks of 20,000 characters and makes one last call that merges the chunk summaries into a coherent overall summary.